**Which key in the Claude Desktop MDM profile sets the models a user is allowed to use? Claude for Government tenant.**

The device configuration profile is the wrong place to look. In Claude for Government, model access for Claude Desktop users is controlled through seat tiers, not through profile changes. The profile tells the app where to reach Claude for Government and, on managed devices, hides the claude.ai sign-in option. Each user needs a seat tier with at least one model enabled, which you can confirm with your tenant administrators. If a user is missing a model, check that user's seat tier, and keep in mind that a model can also need a newer version of Claude Desktop.